An ID that starts with `env_` identifies an environment in Claude Managed Agents, and a session receives it through the `environmentID` argument. To get one for a cloud environment with limited networking that still permits package managers and MCP servers, PHP code sets `allow_package_managers` and `allow_mcp_servers` to `true` inside `networking`. The SDK method that accepts this configuration is `$client->beta->environments->create`.

```php
$environment = $client->beta->environments->create(
    name: 'my-dev-env',
    config: [
        'type' => 'cloud',
        'networking' => [
            'type' => 'limited',
            'allow_package_managers' => true,
            'allow_mcp_servers' => true,
        ],
    ],
);
```